"Rotate signing secret" is the first step in updating a webhook receiver after a Claude Security project has moved from the earlier version. The full procedure in this Enterprise-plan beta is:

1. Open Webhooks and click "Rotate signing secret."
2. Copy the secret, which is shown once.
3. Add it to the receiver with a Standard Webhooks check.
4. Turn the webhook on if it's off, then click "Send test event."

Slack webhooks don't need these steps.